Support tickets at a yoga studio's booking site share a pattern: the members reporting video trouble in live classes all use Firefox. The studio's freelance developer built the classes on the Zoom Meeting SDK Web and wants to know why one browser misbehaves.

The Meeting SDK Web troubleshooting guide in the partner-built Zoom plugin puts video issues on Firefox down to WebRTC: Firefox uses a different WebRTC implementation. Its recommended order of work is to test in Chrome first and then adapt for Firefox. The same guide's quick diagnostic workflow also says to test in Chrome or Edge first, calling them the most compatible.

So the developer confirms that the class video works in Chrome, then turns to adapting the integration for Firefox.